The working mental model taught in Claude Academy's AI Capabilities and Limitations course rests on four properties of AI. It treats each property as a continuum, a range along which a task can sit at different points. Characteristic failures, meaning the typical ways AI output goes wrong, are explained in this model as intersections of the properties. Holding this model is the first key takeaway of the course's final lesson.